A meeting-notes product streams Claude's summaries through a Rust service. Now and then a summary stops partway, and the logs record only a generic "stream failed" line that the developer wrote as a catch-all. She wants to tell when the API itself reported a problem mid-response. The Claude API Rust SDK has a specific error for that case: an API error in the middle of a stream surfaces as `anthropic::StreamError::Event`, which has a `kind()` method.

Her error handling around the stream can therefore check for `anthropic::StreamError::Event` and call `kind()` on it, then log the result in place of the catch-all text. That check also gives the service a place to decide what happens next, since the SDK does not retry a stream once it has started and the interrupted summary will not be requested again automatically.